Developers on Microsoft Foundry, Claude Platform on AWS, Amazon Bedrock (including bedrock-runtime), or the Claude API have a stable way to let Claude navigate and act on webpages in their own browser. The same holds for Claude Models on Google Cloud, in both the Anthropic managed and Google managed forms. The feature marked stable across all of these is the browser use tool, `browser_toolset_20260801`.